**Explaining gaps in a Claude Tag change history**

A missing event has four ordinary explanations. The request may have been a `GET`. It may have changed nothing and sent no secret. It may have been refused before anything was stored. Or the change may date from a time with no recording at all, because the Activity Feed captures Claude Tag changes only while the organization's Compliance API is on. The Claude Tag API that sends such requests is a beta for Claude Enterprise organizations only.